**Q: Synthetic messages, Claude Agent SDK for TypeScript. Can the reply be traced back to the message I injected?**

Yes, from version 0.3.265, provided that the message was sent with both `isSynthetic: true` and a `uuid`. That release of the Claude Agent SDK for TypeScript added `user_message_uuid` and `user_message_uuids` to the first reply and to the result of such a synthetic turn, meaning the turn started by that message. The two fields name the message that started the turn, so you can compare them against the `uuid` you assigned when sending. The change was described for messages that carry a `uuid`, so include one on any synthetic message whose reply you want to identify.